Someone who set up vulnerability scans in Claude Security (beta, Enterprise plans) before late November 2026 will usually find their findings in a new project, with the original archived. That automatic move covered most projects but skipped some, among them any that the user had already archived. The old interface can't be opened, exports no findings and runs no scans. The cause was the retirement of the earlier version of Claude Security on November 23, 2026.